One team has a new eval with plenty of room and wants a higher score, which is the recommended aim in that situation. A second wants each request to cost less, and a third wants faster responses, both keeping the headline metric within noise of baseline. A fourth is switching its Claude-powered app to another model and needs the headline metric to recover there. All four can use an eval hill-climb, but the loop runs differently for each, so the optimization goal is agreed before anything else.